The per-thread event endpoints of Claude Managed Agents (beta) expose what happened inside one thread, the context-isolated event stream of a single agent in a multiagent session:

```
GET /v1/sessions/{sid}/threads/{tid}/events   (list)
GET /v1/sessions/{sid}/threads/{tid}/stream   (stream)
```

They are needed because the primary thread, meaning the session-level stream, is condensed. Beside the coordinator's trace it shows thread status transitions and cross-thread messages, and it does not show every tool call that a subagent makes.